`web_search` and `web_fetch` are the two Claude tools that web domain restrictions govern. A restriction is written with one of two fields. `allowed_domains` means the tool can reach only the listed hosts, and `blocked_domains` means the tool can never reach the listed hosts. The field names are identical in the Messages API (Available) and in Managed Agents (Beta, with the `managed-agents-2026-04-01` header).